I'm new to all this and wondering how much of a big company's code an AI can really write. What share did Claude write at Mercado Libre?

For 2025, Anthropic's case study puts it at about 40% of the code that Mercado Libre shipped to production. That code was written by Claude and reviewed by a human engineer before release. The balance kept shifting after that: by 2026, the case study says, human-written code had become the exception at Mercado Libre, the Latin American e-commerce and fintech company that rolled out Claude Code across its engineering organization.